**Q: Our organization had the standalone Claude Science app turned on all along, so Claude Science in Claude should already be enabled for us, shouldn't it?**

No. Having the standalone app turned on doesn't turn on Claude Science (beta) in Claude. Once it's available for your organization, an admin goes to **Organization settings > Claude Science**, selects **Set up**, and follows the steps. In the standard path, **Chat and Cowork unified** is turned on beforehand in **Organization settings > Capabilities**.

Check the network access option in **Set up**: it applies to your whole organization and usually starts on. Organizations with zero data retention for Claude Code follow separate steps instead, and those with HIPAA compliance enabled start with their own.